**Q: I'm new to this and writing my own QC script. What plotting tools does the single-cell-rna-qc skill give me?**

Three functions live in `qc_plotting.py`, part of the single-cell-rna-qc skill in Anthropic's Bio-Research plugin. `plot_qc_distributions(adata, output_path, title)` generates comprehensive quality control (QC) plots. `plot_filtering_thresholds(adata, outlier_masks, thresholds, output_path)` visualizes the filtering thresholds. `plot_qc_after_filtering(adata, output_path)` generates post-filtering plots. In each, `adata` is your AnnData object. One of the skill's examples plots an initial view after calculating metrics, with no filtering yet:

```python
calculate_qc_metrics(adata, inplace=True)
plot_qc_distributions(adata, 'qc_before.png', title='Initial QC')
```